**Orchestration, recruiting and custom agents on one platform**

An orchestration agent, an AI recruiter that applicants can speak with, and a place for customers to build their own agents are the three main ways Claude powers one AI-native platform for frontline workforce management. Anthropic's case study names them Fountain Copilot, AI Recruiter and Agent Studio, and the platform belongs to Fountain.